**zoom-meeting-sdk-windows: combining video and audio**

The zoom-meeting-sdk-windows skill in the partner-built Zoom plugin (anthropics/knowledge-work-plugins) merges raw video and raw audio from the Zoom Meeting SDK for Windows into one MP4. It passes ffmpeg both inputs, each preceded by its own format flags, and ends with `-c:v libx264 -c:a aac -shortest output.mp4`. The frame size 1280x720 is an example value.

```cmd
ffmpeg -video_size 1280x720 -pixel_format yuv420p -f rawvideo -i output.yuv ^
       -f s16le -ar 32000 -ac 1 -i audio.pcm ^
       -c:v libx264 -c:a aac -shortest output.mp4
```